`ant messages create` is the `ant` CLI command that sends a Claude Messages API request from the terminal and prints the JSON response. The flags `--model`, `--max-tokens` and `--message` carry the request. Inside the `--message` value, the keys and the role value are written without quotes.

```bash
ant messages create \
  --model claude-opus-5-6 \
  --max-tokens 1000 \
  --message '{
    role: user,
    content: "What should I search for to find the latest developments in renewable energy?"
  }'
```